**Quick Entry global hotkey in Claude Desktop on Linux (beta)**

The Quick Entry global hotkey in the Linux beta of the Claude desktop app depends on which display system your desktop session uses. It works on X11. On native Wayland it has an added condition: your desktop environment's GlobalShortcuts portal is required. If the hotkey doesn't respond in a native Wayland session, check whether the desktop environment provides that portal.